`eprintln!` is the safe macro for printing a diagnostic line from a STDIO-based Model Context Protocol (MCP) server in Rust. It writes to stderr rather than stdout, so it leaves the server's JSON-RPC messages intact. It takes the place of `println!`, which writes to stdout and breaks a STDIO server.

```rust
// Bad (STDIO)
println!("Processing request");

// Good (STDIO)
eprintln!("Processing request"); // writes to stderr
```